**Q: In screen reader mode, Claude Code pauses at launch before the prompt shows up. VoiceOver finishes speaking well before that. Can I tune the delay?**

Yes, with the `CLAUDE_AX_STARTUP_QUIET_MS` environment variable. It sets how long Claude Code waits after the confirmation line, such as `[Screen Reader Mode: on via flag]`, before it draws the first prompt in screen reader mode. The variable requires Claude Code v2.1.217 or later.

If you don't change it, Claude Code waits 3 seconds so that your screen reader can finish speaking the confirmation line. You can also press any key to end the wait early.